**Q: Scrolling the transcript to see how a modernization is going gets tiring. Is there some kind of live view, and how do I turn it on?**

The Code Modernization plugin for Claude Code has a live progress pane, currently in early access, that sits beside the transcript. It shows the map of your code, how far each part has got, each built module's proof verdict and what to run next. It works in any language and for any of the plugin's three ways of building.

The pane needs Claude Code's early-access function hooks, so start Claude Code like this:

```
CLAUDE_CODE_ENABLE_FUNCTION_HOOKS=1 claude
```

Without that flag nothing changes.